**Q: On our CI we always pass API tokens as env vars. Same approach for Claude Tag's environment variables, right?**

No. In Claude Tag (Claude in Slack), an API key, token, or other credential goes in a connector and never in an environment variable. Every session running on the environment reads those variables, and Claude can print them, so a token stored there is exposed to each of those sessions.

A connector defines a system Claude can reach and the credential it uses for that system. It stores the credential outside the sandbox where Claude works and attaches it to matching requests at the network layer. Keep environment variables for values every session is meant to see, such as a deployment target or a feature flag.